**Q: I assumed MCP roots confine a server to the folders the client lists. If so, why deprecate something that useful?**

Roots don't confine anything. In the Model Context Protocol (MCP), Roots provides "informational guidance" about which directories or files a server should operate on, and servers are not required to respect it.

That looseness is one of three reasons why SEP-2577, created on 2026-04-14, deprecated the feature. The first is vague semantics: since roots are only informational, their utility is reduced. The second is low adoption, with few clients implementing roots support and few servers relying on it. The third is overlap with more explicit alternatives, because working-directory context can be supplied through tool parameters, resource URIs, server configuration or environment variables. Roots keeps working unchanged during the deprecation period.